A result count of 1–500 is the example given for a slider, the control recommended for limit/offset decisions in an interactive data playground. Sorting is handled by two controls together, a dropdown and an ASC/DESC toggle for ascending or descending order, as when ordering by column. These pairings of decision and control are set out in the data-explorer template of the playground skill, which is part of Claude Code's Playground plugin.